**Q: I've counted three Zocks tools for AI results, with separate "get" tools for an AI result and an agent result. Do I have that right?**

You do. The Zocks listing in the Claude marketplace names three tools under the `ai_results` prefix: `ai_results_list_results`, `ai_results_get_ai_result` and `ai_results_get_agent_result`. By name, the first lists results, while the other two get an AI result and an agent result respectively. The listing shows only these names and doesn't explain how an AI result differs from an agent result. Zocks, which connects Claude to financial advisors' client data, lists five other tools, covering contacts and meetings.